**Rust + Claude API: what should `main` look like, and how is the client constructed?**

Use an async `main` under `#[tokio::main]` that returns `anthropic::Result<()>`, and build the client with `Client::from_env()?`. In the Anthropic Rust SDK, `Client` is imported from the crate root, and the Messages API types come from `types::messages`:

```rust
use anthropic::{
    Client,
    types::messages::{MessageCreateParams, MessageParam, Model},
};

#[tokio::main]
async fn main() -> anthropic::Result<()> {
    let client = Client::from_env()?;

    Ok(())
}
```

Keep the `?` after `from_env()`, and finish the function with `Ok(())`. You go on to use `MessageCreateParams`, `MessageParam` and `Model` when assembling a request. The project needs both the `anthropic` crate and `tokio` with the features `macros,rt-multi-thread`.